`thinking.types.disabled.supported` in the Claude Models API reports one thing: whether a model accepts `thinking: {type: "disabled"}`, the setting that turns thinking off. Models that don't support thinking at all also report `true`, so the flag is not evidence that a model can think. A `false` value means the setting gets a 400 error. Claude Sonnet 5.5 is a model with `false` here, while its `thinking.types.between_tools.supported`, which covers turning off up-front thinking, is `true`.